**What idle timeout for an ALB in front of the Claude apps gateway? Do I need to crank it up?**

The rule is that the load balancer's idle timeout must be longer than the gateway's keepalive interval. A default such as the ALB's 60 seconds is enough to hold a quiet stream open.

On upstreams other than `provider: anthropic`, the gateway sends a server-sent events (SSE) `ping` after about 15 seconds of silence, well inside 60 seconds. With `provider: anthropic`, it relays the Anthropic API's own pings. One exception applies: gateways older than v2.1.229 send nothing during quiet periods on the non-`anthropic` upstreams, so those need an update or a higher timeout.